**Keep-research-focused prompt: the numbers**

The keep-research-focused prompt is system prompt text telling Claude Opus 5.6 to keep tool outputs small, search narrowly, and widen only after a miss. It exists because the model can read more than Claude Opus 5.5 on some tasks with search or document tools, sometimes more than needed. Anthropic's testing found less needless research and a 10–33 percent cost cut on document and research tasks, along with slightly lower scores on web research and workflow evaluations. It isn't recommended for coding.